# True or false: what the Claude SDKs do with a structured outputs type

Structured outputs let you give Claude a schema and receive JSON that follows it. Test these statements about the SDK helpers that build the schema from a type.

**1. Every SDK transforms the schema it derives.** False. TypeScript, C#, Go and PHP do. The Java SDK, given a class through `outputConfig()`, runs local validation instead and rejects constraints that the API does not support.

**2. In TypeScript, a single function both transforms the schema and validates the answer.** False. The work is split: `zodOutputFormat()` transforms the Zod schema, and `client.messages.parse()` validates the response and exposes the schema-typed result as `parsed_output`.

**3. In Go, a struct is used as the schema through the beta messages method.** True. Using a struct this way is a beta feature, and the call is `client.Beta.Messages.New`.

**4. Go developers must use the beta method to get structured outputs at all.** False. The stable `client.Messages.New` is available when you pass a raw JSON schema in place of a struct.

**5. The Go beta call fills a variable that you supply.** True. `Schema` receives a pointer, and the SDK generates and transforms the schema from the struct, then unmarshals the response into that variable:

```go
type Review struct {
	Product  string `json:"product"`
	Positive bool   `json:"positive"`
}

client := anthropic.NewClient()

var review Review
_, err := client.Beta.Messages.New(context.Background(), anthropic.BetaMessageNewParams{
	Model:     anthropic.ModelClaudeOpus5_6,
	MaxTokens: 1024,
	Messages: []anthropic.BetaMessageParam{
		anthropic.NewBetaUserMessage(anthropic.NewBetaTextBlock(
			"Classify this review: The desk lamp is excellent.",
		)),
	},
	OutputConfig: anthropic.BetaOutputConfigParam{
		Format: anthropic.BetaJSONOutputFormatParam{Schema: &review},
	},
})
if err != nil {
	panic(err)
}
```

Once the error check passes, the program reads `review.Product` and `review.Positive`.